Working on a live product catalog through a conversation with Claude, without exporting data, opening spreadsheets or switching tabs, is what the Merchkit plugin offers, according to its entry in the Claude marketplace. That entry calls Merchkit an AI-Native product catalog built for agentic commerce, and it labels the product with four terms: PIM, PXM, Product Feed and Agentic Commerce Optimization.